So that reports sound like the plant that reads them, Claude for Manufacturing displays the plant's own terms rather than canonical names. Setup asks whether people say job, work order or traveler, and cell, line or work center, capturing a word for each of six join keys and for organizational units. Collisions with build terms are stored as both words; "work order" is the constant case, since repair tickets in maintenance systems share that name. This step is group 5 of the Anthropic plugin's onboarding interview.